Total payments should reach 100% of the prior year's tax, or 110% when adjusted gross income (AGI) exceeded USD 150k, according to a reminder written for small business owners. The reminder comes just after the quarterly payment section and just before the assumptions in an estimated tax summary prepared for accountant review. It is called the safe harbor note and comes from the tax-season-organizer skill in Anthropic's Small Business plugin.